**Planning next quarter's roadmap for a coding assistant built on Claude Opus 4.8. Do I have to pick between quality and token efficiency, or can product changes help both?**

Three changes work toward both goals together:

1. Set the effort parameter, which tunes intelligence versus token spend, to `xhigh` or `high`.
2. Add autonomous features, such as an auto mode.
3. Reduce the number of human interactions your users must provide.

The last two address where the tokens go: Claude Opus 4.8 tends to use more of them in interactive settings, primarily because it reasons more after user turns. One condition comes with fewer interactions. The task, intent, and relevant constraints need to be specified upfront in the first human turn.